Building a single-file TypeScript Agent SDK executable for a platform other than your own machine's requires that other platform's Claude Code binary. For a Linux x64 build, get it with `npm install @anthropic-ai/claude-agent-sdk-linux-x64 --force`. An executable produced by `bun build --compile` holds just one platform's binary, which means the import that embeds it must name the platform package corresponding to the value given to `--target`.